# Recipe: a coverage-first code reviewer on Claude Sonnet 5 with one model call

This recipe suits a small project that sends a diff to Claude Sonnet 5 once and has no further stage after it.

**Step 1. Remove restraining language.** Search the existing prompt for wording like "only report high-severity issues," "be conservative," or "don't nitpick." Claude Sonnet 5 might take such instructions more faithfully than earlier models, so bugs it has identified, especially lower-severity ones, may never appear in the output.

**Step 2. Add the recommended coverage prompt.**

```text
Report every issue you find, including ones you are uncertain about or consider low-severity. Do not filter for importance or confidence at this stage - a separate verification step will do that. Your goal here is coverage: it is better to surface a finding that later gets filtered out than to silently drop a real bug. For each finding, include your confidence level and an estimated severity so a downstream filter can rank them.
```

**Step 3. Leave the verification sentence in place.** The text mentions a separate verification step, yet the prompt can be used when no such step exists. Consider building one later, because taking confidence filtering out of the finding step often helps.

**Step 4. Check the result.** Pick a subset of your evals or test cases, run the old and new prompts against it, and iterate. Look for a gain in recall (the fraction of known bugs that the reviewer reports) or in F1 score (a combined measure of precision and recall).